A Claude Enterprise job that reads per-member cost, checks spend limits and then changes a limit does not need a separate credential for each step. One Enterprise Admin API key is enough if it carries permission for everything the job calls. Ask the primary owner, who selects permissions (scopes) at key creation, to include three of them. Reading limits through the Spend Limits API takes `read:spend_limits`, changing them takes `write:spend_limits`, and querying the cost endpoint of the Usage and Cost Analytics API takes `read:analytics`.